A reproductive health coordinator wants charts of her clinics' key measures, but she can't ask government nurses to fill in a new form. The International Rescue Committee (IRC) worked under a similar limit in Burkina Faso. It started from the local team's list of 15 core indicators, the measures that the team tracks. The IRC then used Claude, through Claude Enterprise, to create a customized visualization template rendered as a single HTML file. The resulting dashboards work offline and cover more than 15 core health and reproductive health indicators. They required no changes to how Ministry of Health facilities collect data. The single-file format solved two problems: the team could build and adapt it directly with Claude, and it works where the internet doesn't.